A math-olympiad coach app offers a "think harder" switch that students flip mid-conversation. The developer has frozen the model, instructions and tool list, and wants to know what else must stay put for prompt caching.

Six more items affect the prompt on the Claude API and should be constant for the lifetime of a cached conversation:

- `tool_choice`
- `thinking`
- `context_management`
- `output_config`
- `output_format`
- the set of active `anthropic-beta` headers

If the switch alters `thinking` while `model`, `system` and `tools` match, cache diagnostics (the comparison requested through `diagnostics.previous_message_id`) reports `cache_miss_reason.type` as `unavailable`. No `*_changed` type exists for these parameters, and the request is still processed normally. The app can read the switch when a conversation starts and keep that setting. Since `unavailable` also covers very long conversations whose divergence is beyond the comparison horizon, it does not by itself prove that a parameter changed.